Two designs are on the whiteboard for a library's catalog-cleanup tool. In one, a librarian watches the agent narrate each record it touches. In the other, she submits the job in the morning and reads the outcome later.

The second design suits Claude Fable 5.2. The model works well on long-running asynchronous tasks, and Anthropic recommends it for work where nobody needs frequent updates.

The first design can be approached but not fully delivered. The developer can combine a reminder appended by the agent loop after several silent steps (a turn-scoped system message with `clear_at: "next_user_message"`, beta, header `mid-conversation-system-clear-at-2026-08-21`, where mid-conversation system messages are supported) with system prompt text asking for an opening line, brief updates and a closing recap. Together these increase interactive updates, but runs of several tool calls between updates should still be expected.